A contractor is patching a hobby-store chatbot that is frozen on TypeScript Agent SDK 0.2.x. The owner wants a new greeting exchange that can later grow into a longer chat, so a single throwaway question is not enough.

On Agent SDK 0.2.x or earlier, interactions beyond a single prompt were handled by creating a session with the V2 API. The code creates the session with a model, sends a message, and then loops over the streamed response:

```typescript
import { unstable_v2_createSession } from "@anthropic-ai/claude-agent-sdk";

await using session = unstable_v2_createSession({
  model: "claude-opus-4-7"
});

await session.send("Hello!");
for await (const msg of session.stream()) {
  // handle each message
}
```

The `await using` declaration needs TypeScript 5.2+ and closes the session when the block exits. TypeScript Agent SDK 0.3.142 removed `unstable_v2_createSession`, so this code needs a rewrite with `query()` before an upgrade to that version.